A lawyer at a large firm handles trademark enforcement for two clients. While drafting for one, she asks herself whether the tool that organises her client files could pull in what it holds about the other.

The ip-legal plugin in Anthropic's claude-for-legal repository keeps each client or engagement in its own matter workspace. Its matter-workspace skill says that it never reads across matters unless one setting, `Cross-matter context`, is `on` in the practice-level CLAUDE.md. The rule follows from the skill's purpose: in multi-client private practice, context from one matter must not leak into another.

To see which behaviour applies to her, she opens the practice profile and checks that setting:

```
~/.claude/plugins/config/claude-for-legal/ip-legal/CLAUDE.md
```

If `Cross-matter context` is not `on`, the skill does not read across her matters. Setting it to `on` is the one stated exception.